Schedule of Activities is written SoA, and Patient-Reported Outcome is written PRO. Confidence Interval, Odds Ratio and Hazard Ratio are shortened to CI, OR and HR respectively. Per-Protocol becomes PP and Intent-to-Treat becomes ITT. Mixed Model for Repeated Measures goes by MMRM, and Analysis of Covariance by ANCOVA. These statistics and study-design short forms are sample entries in the abbreviation list of `04-protocol-operations.md`, part of the clinical trial protocol skill that Anthropic keeps in its life-sciences GitHub repository.